**Is there a way to look for tours and things to do on a trip from inside Claude?**

Yes. The Claude marketplace on claude.com lists an app called Viator, which carries the tagline "Book travel experiences around the world". Its purpose is discovering and booking things to do. The app searches Viator's catalog of tours, attractions and experiences, and the search is done in natural language, meaning that you describe what you want in ordinary words. The listing describes the starting point simply: you say where you are going and what you are interested in, and the app helps you explore relevant options. The marketplace page has an "Add to Claude" link.